**Walkthrough: leaving chart 1.x and switching the setup token to Vault**

Tomas runs an MCP tunnel on Claude Platform (research preview) with a 1.x release of the Anthropic Helm chart and programmatic access. In that mode the setup component, a job that the chart runs, authenticates to the Tunnels API through Workload Identity Federation. He wants chart 2.1.0, and he wants the job's OIDC token to come from Vault.

**The tunnel ID.** Chart 2.0.0 relocated it, so before upgrading he deletes `api.wif.tunnelId` and puts the same `tnl_...` value under `tunnel.id`. Leaving `tunnel.id` unset would have been safe, since a re-run of the setup component reuses the ID saved in the `mcp-tunnel` Secret. He moves it anyway so that `values.yaml` describes the deployment accurately.

**The federation rule.** In the Claude Console he changes the rule's scope from `org:manage_tunnels` to `workspace:manage_tunnels`.

**The token source.** The chart projects a Kubernetes ServiceAccount token by default. Tomas mounts the Vault-issued token with `setup.extraVolumes` and `setup.extraVolumeMounts`, then points `api.wif.tokenFile` at the mount path. The chart assigns that path to `ANTHROPIC_IDENTITY_TOKEN_FILE`, and the setup component reads the token from it. SPIFFE or a cloud-SDK sidecar would be wired up the same way.

**The upgrade.**

```bash
helm upgrade mcp-tunnel \
  oci://us-docker.pkg.dev/anthropic-public-registry/charts/mcp-tunnel \
  --version 2.1.0 \
  -n mcp-tunnel \
  -f values.yaml
```

The `--version` flag prevents an unexpected jump to a newer chart. He passes his full `values.yaml` and skips `--reuse-values`, whose deep merge can silently fail to remove deleted routes. Later routine edits to routes, replica count or NetworkPolicy use this same command.